Onboarding to legacy or unfamiliar code went faster and produced fewer escalations at four U.S. organizations using Claude Code, according to IDC. Software delivery at those organizations changed as well, since features were developed faster and releases per application per year increased. These results come from the study that IDC carried out with Anthropic's sponsorship, the IDC Business Value Solution Brief for Claude Code.